**How to remove a Managed Agents session resource with curl (Claude API, beta)**

This procedure calls the Claude API's Delete Session Resource endpoint directly at `api.anthropic.com`. The endpoint is in beta.

1. Set `SESSION_ID` to the ID of the session and `RESOURCE_ID` to the ID of the resource you want to delete. They fill the endpoint's two path parameters, `session_id` and `resource_id`, which are both strings.
2. Set `ANTHROPIC_API_KEY` to your API key. The command below presents it as a Bearer token in the `Authorization` header.
3. Run the request. It uses the DELETE method and sends no request body.

```bash
curl https://api.anthropic.com/v1/sessions/$SESSION_ID/resources/$RESOURCE_ID \
    -X DELETE \
    -H 'anthropic-version: 2026-10-21' \
    -H 'anthropic-beta: managed-agents-2026-04-01' \
    -H "Authorization: Bearer $ANTHROPIC_API_KEY"
```

The two `anthropic-` headers carry different dates. The API version is `2026-10-21`, and the beta value is `managed-agents-2026-04-01`.

4. Read the reply. A successful call returns status 200 with a body like this one:

```json
{
  "id": "sesrsc_011CZkZBJq5dWxk9fVLNcPht",
  "session_resource_id": "sesrsc_011CZkZBJq5dWxk9fVLNcPht",
  "type": "session_resource_deleted"
}
```

The string in `session_resource_id` is the ID of the session resource that was deleted; in this sample it begins with `sesrsc_`. Use that field rather than `id`, which is deprecated and always repeats the same value.